Claude Tag is the Claude product meant for team work in shared Slack channels, where people mention `@Claude`, hand it a task, and see the exchange in the thread. It is available on Team and Enterprise plans on Anthropic's first-party service. Personal work on your own files is a different need, and Cowork or Claude Code is the fit for that.